**Q: Writing error handling for Plugin deletion. Any endpoint-specific codes to catch, and where in the response do they show up?**

There are two. The Delete Plugin endpoint of the Claude Plugins API (`DELETE /v1/organizations/plugins/{plugin_id}`, available to Claude Enterprise organizations only) can return:

- `cmek_key_disabled`, with HTTP status 400
- `sandbox_egress_restricted`, with HTTP status 403

Look for the code in the response body at `error.details.error_code`. Your handler also needs a fallback, since the general HTTP errors can come back from this method as from any other. Status alone won't identify the cause: a 400 is also what you receive when you try to delete a Plugin synchronized from a repository, so compare `error.details.error_code` before concluding that a 400 means `cmek_key_disabled`.